**`plugin_name` vs `qualified_plugin_name` in Claude plugin analytics: what's the difference?**

Both fields appear on each row of the Claude API's Get Plugin Usage response (`GET /v1/organizations/analytics/plugins`). `plugin_name` is a string containing just the name of the plugin. `qualified_plugin_name` joins the plugin name with the name of its marketplace, as in `serena@claude-plugins-official`. The qualified form isn't always available: its type is string or null, and it is null when the value isn't known. Reach for `qualified_plugin_name` when the marketplace matters to your report, and write your code to handle rows where it is null.